To have a Claude prompt cache entry live for an hour instead of the default five minutes, add a `ttl` value to the breakpoint marker. On a system text block in a Claude API request, the 1-hour form looks like this:

```json
{"type": "text", "text": "<large shared prompt>", "cache_control": {"type": "ephemeral", "ttl": "1h"}}
```

Leaving out `ttl` gives `"cache_control": {"type": "ephemeral"}`, which uses the 5-minute lifetime. Both lifetimes are set through the same `cache_control` field with the same `"ephemeral"` type.